**Do I need two passes over a Claude stream in Java, one for showing tokens to the user and another for saving the whole reply? It feels wasteful, but I can't see how one pipeline does both.**

One pipeline is enough in the Anthropic Java SDK. Attach a `MessageAccumulator` (the helper that rebuilds the final message from events) with `peek`, then narrow the stream down to text for display:

```java
streamResponse.stream()
    .peek(accumulator::accumulate)
    .flatMap(event -> event.contentBlockDelta().stream())
    .flatMap(deltaEvent -> deltaEvent.delta().text().stream())
    .forEach(textDelta -> System.out.print(textDelta.text()));
```

Order matters here. `peek(accumulator::accumulate)` sits ahead of both `flatMap` steps, so the accumulator sees the raw events, while the later steps keep only text deltas for printing. Once the stream has been read to its end, `accumulator.message()` gives you the full `Message` to save. Calling it earlier throws.